Three firmware engineers on a smart-thermostat project each explain the board's flashing procedure to Claude Code in their own words, and one also has a private habit for drafting commit messages. Custom Agent Skills cover both needs without any API upload. In Claude Code a custom Skill is filesystem-based: a directory containing a `SKILL.md` file, which Claude discovers and uses automatically.

The location sets the scope. Project Skills go in `.claude/skills/`, and personal Skills go in `~/.claude/skills/`:

```
.claude/skills/flash-board/SKILL.md
~/.claude/skills/commit-notes/SKILL.md
```

Each `SKILL.md` starts with YAML frontmatter holding a `name` and a `description` that says what the Skill does and when to use it. Skills can direct Claude to run code, so the team should use only ones they wrote or obtained from Anthropic, and thoroughly audit any from an untrusted source.